**Q: I keep seeing "task budgets" mentioned next to effort in Claude Platform. Is that a hard cap on tokens, or another name for effort?**

Neither description fits. A task budget gives Claude a token budget for the full agentic loop, meaning the whole run of steps in an agent's job. The budget is advisory: its purpose is to help the model self-regulate on long agentic tasks.

Effort is a separate control. In the Messages API it's set with `output_config.effort`, and it governs how many tokens Claude spends when responding, across text, tool calls and thinking. Look at task budgets when the concern is a long agent run as a whole.